**What did Cogent say it would build next with Claude?**

In its case study on claude.com, the cybersecurity startup Cogent named two capabilities it was working toward. One is fully autonomous remediation, in which systems identify and fix vulnerabilities with minimal intervention. The other is offensive security simulation, in which agents replicate attacker behavior. CTO Geng Sng described the second as exploratory: "We are exploring Claude-powered agents that simulate sophisticated attackers, chaining misconfigurations and privilege escalations to uncover attack paths before adversaries do." He also stated the longer aim: "Our goal is fully autonomous systems, reducing millions of exploitable issues toward zero."